**How keyless Foundry mode authenticates**

Keyless Foundry mode lets the Claude Office add-in call a Foundry resource with the user's Microsoft Entra identity in place of an `azure_api_key`. The add-in acquires an access token whose audience is `cognitiveservices.azure.com`, sends it as `Authorization: Bearer` on every Foundry call, and re-acquires it before expiry. Azure validates the token and then checks that the user holds the **Cognitive Services User** role on the resource. No key is stored anywhere in this setup.